**Q: Our remote MCP server isn't in Claude Tag's connector list. How do I get it in?**

After clicking **Add** on the **Claude's connectors** tab in **Organization settings > Claude Tag**, select **Custom connector** and set **Credential type** to **MCP Connector**. Choose your server if the picker lists it. If it doesn't, select **Add custom connector…**, enter the server's URL, and click **Verify connector**. That step also adds the server to your organization's **Connectors** page. Should a **Register anyway** option appear, check the URL before you click it. Admins who don't see **Add custom connector…** need an Owner to add the server for the organization. A server added from this tab is on in every workspace and channel unless its host is already listed there.